**Finding a plugin or skill for a Slack channel in Claude Tag**

An Owner who wants a Slack channel or workspace to have a plugin or skill that isn't yet on Claude Tag's **Skills and plugins** tab can search the rest of the organization's library for it. That search is available to an Owner on a workspace's or channel's page, opened from the **Channels** tab. It happens in the dialog reached by selecting **Add** under **Claude's access**. The dialog's **Plugins** and **Skills** tabs are the place to look, and they also show everything the **Skills and plugins** tab already holds.